The IDE offers two classes with the same name, and a developer on a tabletop campaign note-keeper in Java doesn't know which to import. The ticket says to switch on a pre-release Claude feature for the app's chat requests.

The feature on the ticket is context editing, a beta feature of the Claude API. In the Anthropic Java SDK it is enabled with the beta header constant `AnthropicBeta.CONTEXT_MANAGEMENT_2025_06_27`, sent through `client.beta().messages().create(...)`. The `MessageCreateParams` to choose is the one in `com.anthropic.models.beta.messages`, the package that also holds the return type, `BetaMessage`. `AnthropicBeta` lives one level up, in `com.anthropic.models.beta`.

```java
import com.anthropic.client.AnthropicClient;
import com.anthropic.client.okhttp.AnthropicOkHttpClient;
import com.anthropic.models.beta.AnthropicBeta;
import com.anthropic.models.beta.messages.BetaMessage;
import com.anthropic.models.beta.messages.MessageCreateParams;
import com.anthropic.models.messages.Model;

void main() {
    AnthropicClient client = AnthropicOkHttpClient.fromEnv();

    BetaMessage message = client.beta().messages().create(
        MessageCreateParams.builder()
            .model(Model.CLAUDE_OPUS_5_6)
            .maxTokens(1024L)
            .addBeta(AnthropicBeta.CONTEXT_MANAGEMENT_2025_06_27)
            .addUserMessage("Hello, Claude")
            .build());
}
```

The bare `void main()` is JDK 25 style. On earlier JDKs, back to Java 8, put the body in `public static void main(String[] args)` within a class.